**The shape of a Managed Agents event loop in Rust**

Messages, tool calls, echoed confirmations, errors and status changes all arrive on the same stream in Claude Managed Agents (beta), so a Rust client sorts them in one `match`. The loop header is `while let Some(event) = stream.try_next().await?`. Arms cover the agent's side (`AgentMessage`, `AgentToolUse`, `AgentMcpToolUse`, `AgentCustomToolUse`), the user's side (`UserToolConfirmation`, `UserCustomToolResult`) and the session (`SessionError`, `SessionStatusIdle`, `SessionStatusTerminated`). A last wildcard arm ignores whatever remains. The matched type is `BetaManagedAgentsStreamSessionEvents`.

```rust
use anthropic::types::beta::sessions::events::BetaManagedAgentsStreamSessionEvents as Event;

while let Some(event) = stream.try_next().await? {
    match event {
        Event::AgentMessage(message) => { /* show message.content */ }
        Event::SessionStatusTerminated(_) => break,
        _ => {}
    }
}
```